**Two plugins, one helper name**

Ravi works in application security and starts his sessions as a reviewer role supplied by a plugin. After a colleague adds a second plugin whose reviewer has the same name, he needs a way to say which one he means.

In Claude Code, the `--agent` flag runs a whole session as a subagent, a specialized assistant with its own prompt and tools. For a plugin-provided subagent, the agent name alone is enough for Claude Code to find it:

```bash
claude --agent security-reviewer
```

When multiple plugins provide agents with the same name, Ravi passes the scoped name, which begins with the plugin's name:

```bash
claude --agent my-plugin:security-reviewer
```

If the plugin keeps the agent in a subfolder of its `agents/` directory, the scoped name includes that subfolder:

```bash
claude --agent my-plugin:review:security
```